Among its special cases, the hiring-screener skill in Anthropic's Small Business plugin covers two kinds of applicant with a prior connection to the business. For an internal or referred candidate, Claude is told to ask the owner before drafting anything, because the owner may want to make that call personally. For a candidate who applied before, Claude is told to note it. The skill says someone applying a second time is showing real interest, and the owner will want to know.